**Worked example: tracing what Claude Code loads in `shop/api/`**

Consider a repository with this layout, and a Claude Code session started in `shop/api/`:

```text
shop/
├── CLAUDE.md
└── api/
    ├── CLAUDE.md
    ├── CLAUDE.local.md
    └── tests/
        ├── CLAUDE.md
        └── .claude/
            └── rules/
                └── fixtures.md
```

`CLAUDE.md` files hold written instructions for Claude, `CLAUDE.local.md` holds personal notes, and files in `.claude/rules/` are rules, instruction files split up by topic.

*At launch.* Claude Code loads three files in this order:

1. `shop/CLAUDE.md`, the repository-wide instructions
2. `shop/api/CLAUDE.md`
3. `shop/api/CLAUDE.local.md`

All three end up in context together. The `api` file does not override the repository-wide one, because discovered files are concatenated, ordered from the highest directory down to the working directory. The instructions closest to the launch point come last.

*While Claude works outside `tests/`.* Suppose Claude edits a file directly in `shop/api/`. Nothing from `tests/` has loaded yet, since instruction files in subdirectories of the working directory are not read at launch.

*When Claude reaches `tests/`.* As soon as Claude reads, writes, or edits another file in `tests/`, Claude Code loads `shop/api/tests/CLAUDE.md`. Viewing a file through Bash is enough when the command counts as a read, for example `head` or `cat` on one file in that folder.

The nested `fixtures.md` rule is also deferred: a subdirectory's `.claude/rules/` files load on demand, like that subdirectory's CLAUDE.md. By contrast, a project rule in the project's own `.claude/rules/` with no `paths` frontmatter (the YAML field that scopes a rule to matching files) loads at launch, with the same priority as `.claude/CLAUDE.md`.